**`endUserAttribution` (formerly `enduserAttribution`)**

`enduserAttribution` was added for third-party (3P) deployments in Claude Desktop v1.24012.0 on 2026-07-21. It showed the signed-in user's identity in the sidebar, account menu and Code tab, and included that identity as the OpenTelemetry `enduser.id` attribute on telemetry sent to the deployment's configured collector. Administrators could turn it off, and an existing static `enduser.id` was kept. In v1.25927.0 (2026-08-04) the spelling was corrected to `endUserAttribution`. The earlier spelling was still accepted after that, but it recorded a configuration warning.